**Finding Claude Science spend or comparing active members**

Questions like "how much are we spending on Claude Science?" or "how do its active members compare with our other products?" are answered in the same place. Open Analytics from the user menu, go to the Overview tab, and choose Claude Science in the product filter. Adoption and session metrics are on a separate Analytics tab, the one labeled Claude Science.